A nervous client keeps asking how much he would lose in a market crash. His advisor's firm has no risk tool connected, and she hopes her prep document can include a rough estimate from the holdings.

The `/pre-meeting` skill in Anthropic's Claude for Financial Advisors plugin rules this out. Without a connected portfolio analytics platform such as BlackRock Advisor Center, no volatility, stress, scenario or risk-driver figure that Claude worked out itself may appear. The ban covers assumed sensitivities, asset-class rules of thumb and the holdings themselves, and it covers a substitute table.

One route stays open. A figure that another connected system returns itself can be quoted, attributed to that system and paired with its reference. When the analytics platform is connected, its output is added on top of the performance and drift figures from the portfolio data system and never replaces them.